An architecture firm's developer is building a small internal dashboard for the tools that Claude uses in Slack, and needs to decide which buttons it can offer.

The dashboard would manage Claude Tag Bundles, named sets of access with optional instructions. The Bundle endpoints of the Claude Tag API (beta, Claude Enterprise organizations only) cover five operations: list, get, update, attach and detach. In the Python SDK, they sit under `client.beta.organization.claude_tag.bundles` as `list`, `retrieve`, `update`, `targets.create` and `targets.delete`. A target is one attachment to a Slack channel or workspace. Reading needs the `read:claude_tag` scope, and changes need `write:claude_tag`.

```python
client = anthropic.Anthropic()

bundles = client.beta.organization.claude_tag.bundles.list()

for bundle in bundles:
    print(f"{bundle.id}: {bundle.display_name}")
```

Organization owners and Claude Tag admins create Bundles in claude.ai, and deleting a Bundle is possible only there.